**Q: I've used Snowflake drivers for years. With the SQL API v2, my understanding is that transactions and temp tables only work if everything goes in one multi-statement request. Correct?**

Correct. The snowflake-api skill's reference in Anthropic's claude-tag-plugins repository says that `BEGIN` / `COMMIT` / `ROLLBACK`, `USE`, `ALTER SESSION`, session-variable assignment, and temporary table or stage creation are supported only inside a multi-statement request. That is a request holding several `;`-separated statements with the `MULTI_STATEMENT_COUNT` session parameter set. Within one such request you can mix DDL, DML and SELECT, and a temp table created in statement 1 is visible in statement 2.